**We pushed managed settings to every developer machine for our HIPAA rollout. That covers Claude Code cloud sessions too, doesn't it?**

No. Managed settings that you deploy to computers don't reach Claude Code cloud sessions. If developers will run cloud sessions, have an Owner of your Claude organization set the policy for them in server-managed settings, and include the keys from your managed settings file.

Cloud sessions are part of the unified HIPAA configuration on Claude Enterprise plans and aren't available under the earlier HIPAA configuration. Your Business Associate Agreement (BAA) covers them only after the unified configuration is applied and an Owner has the feature turned on.